Nadia's sales-call recorder simply kills its process when a call wraps up. Reviewing the code, a colleague asks her to make the bot exit properly, and she wants to know what to shut down first.

The meeting-bots guide in the partner-built Zoom plugin for Claude gives a four-step order for a Zoom Meeting SDK bot. First, stop the raw data subscriptions. Second, stop raw recording through the recording controller if recording is active. Third, leave the meeting. Fourth, wait for the status callback `onMeetingStatusChanged(MEETING_STATUS_ENDED)`.

```cpp
void Bot::leaveMeeting() {
    GetAudioRawdataHelper()->unSubscribe();

    auto recCtl = m_meetingService->GetMeetingRecordingController();
    recCtl->StopRawRecording();

    m_meetingService->Leave(LEAVE_MEETING);

    // Wait for onMeetingStatusChanged(MEETING_STATUS_ENDED)
}
```

In this sequence the audio subscription and the recording both end before `Leave(LEAVE_MEETING)` is called, so Nadia reorders her shutdown code to match.